Signing in to the Claude Console is the last of four steps when you bring up Anthropic-operated Claude through an AWS account. Before it come three others, in order: registering on the service page in the AWS Console, finishing the Anthropic organization setup, and creating a workspace and recording its ID. Together these four phases make up account setup for Claude Platform on AWS.